Generating code during a task takes time, places that code in the context window, and is less reliable than running something already written. An Agent Skill on Claude Platform can skip the generation step, spare those tokens and keep results consistent from one use to the next by shipping finished code for Claude to run. These advantages apply even where Claude is able to write the code itself. Such pre-made code is known as a utility script.